**Where do I get the certificate files to set up Defender for Endpoint certificate indicators for Claude Desktop?**

Take them from the software itself. Export the certificates from two signatures: the one on the Claude Desktop installer, and the one on the agent helper that your devices run. The helper is the signed binary that handles chats, tasks, and Code sessions. Before you add a certificate as a Microsoft Defender for Endpoint indicator, confirm that its SHA-1 thumbprint matches one of Anthropic's listed values: `60C2D9C51F09822FFF4F194DE9EEDB67451292D1` (issued October 2026) or `0D7581D2C51C59DF686C3000C70BF543F9F6C6CB` (issued October 2025).